**Decision guide: substitute, quantify or delete?**

Imprecise wording in investment banking (IB) materials does not always get the same fix. The IB Terminology Reference in the ib-check-deck skill (pitch-agent plugin, Anthropic's anthropics/financial-services repository on GitHub) treats it differently by type. These questions sort a phrase into the right treatment.

**Is it a casual word for size or quantity?** Use the listed substitute. "A bunch of" becomes "multiple" or "numerous". Two entries allow a number instead of a word: "tons of" becomes "substantial" or a quantified figure, and "huge" becomes "significant" or a quantified figure.

**Is it a vague quantifier?** Words such as "some", "many" and "several" appear among the patterns to avoid. The reference replaces them with specific numbers.

**Is it a hedge or a filler?** No substitute word is given for these, so the choice is between deleting and sharpening:

- "kind of" and "sort of": remove or be specific
- "really" and "very": remove or quantify
- "pretty much": remove or be precise
- "basically": remove or clarify

**Is it a superlative?** Superlatives without evidence are to be avoided. The reference's own example is "best-in-class", which requires supporting data.

**Is it a statement about where a company stands in its market?** The reference lists three preferred templates for market position, each with a slot to fill:

- "#X player in [specific segment]"
- "Leading provider of [specific offering]"
- "Differentiated positioning through [specific attribute]"

All three bracketed slots use the word "specific", asking for a named segment, offering or attribute. The first template also takes a rank in place of X.